Chloe is a freelance consultant who fixed a typo in a client's meeting-notes skill. She has a terminal open, an Anthropic API key and the skill's ID, and she would rather not write a program for a single upload.

One curl command to the Claude API's Create Skill Version endpoint does it. She sets `SKILL_ID` and `ANTHROPIC_API_KEY` in her shell and runs:

```bash
curl https://api.anthropic.com/v1/skills/$SKILL_ID/versions \
    -H 'Content-Type: multipart/form-data' \
    -H 'anthropic-version: 2026-10-21' \
    -H "Authorization: Bearer $ANTHROPIC_API_KEY" \
    -F 'files[]=@/path/to/file'
```

The key goes in the `Authorization` header as a bearer token, and `-F` attaches the file as form data under `files[]`. The uploaded files must share one top-level directory with SKILL.md at its root. A 200 response carries the new `SkillVersion` object.